Three Claude models run the same repair tasks in a bake-off at a company that makes dispatch software for taxi fleets. The developer left every setting untouched, reasoning that this keeps the test even.

Untouched settings do not mean equal settings. Effort, the level that trades cost for intelligence on a Claude Platform request, has a default that depends on the model:

| Model | Default effort |
| --- | --- |
| Claude Opus 5.5 | `medium` |
| Claude Sonnet 5.5 | `high` |
| Claude Fable 5.2 | `high` on the Messages API |

In this bake-off, Claude Opus 5.5 worked one level below the other two. Comparing defaults is a valid test if it is labeled that way. For a test at a matched level, the developer sets `high` explicitly on Claude Opus 5.5, records the level beside each result, and compares cost per completed task.